**As an org admin on Claude Platform, what knobs do I get specifically for Claude Code usage?**

There are two. The first concerns throughput: Claude Code usage is rate-limited separately, and you can cap its share of the organization's limits under Rate limits in the Claude Console, at `platform.claude.com/spending/rate-limits`. The second concerns money: the Claude Code workspace, which Anthropic creates automatically when a member first signs in to Claude Code with a Console account, supports monthly spend limits for each user. That second control is unique to the Claude Code workspace, so don't expect to find per-user monthly spend limits in the default workspace or in workspaces you create yourself.